**When `--force-conflicts` applies**

`--force-conflicts`, added to the same Helm command that you just ran, gets a self-hosted Claude Managed Agents upgrade past a reported conflict under one condition: `.spec.replicas` is the only field in conflict. Helm reports that conflict because something other than Helm last changed the number of replicas. Check the list of conflicting fields before adding the flag, since this fix covers that single-field case.